`send_files` is the one tool provided by the WeTransfer plugin for Claude. The plugin's marketplace listing names no other under its Tools heading. The plugin itself sends files from a chat through the user's own WeTransfer account, returning a shareable download link or emailing the transfer to recipients.